**Q: Surprise extra VPC after deploying the Long-Horizon Coding Agent Demo with CDK. Why?**

The deploy ran without `vpcId`. In Anthropic's archived riv2025-long-horizon-coding-agent-demo repository, a CDK deploy that lacks that value creates a new VPC. The onboarding guide flags this because the AWS account has a VPC limit, and it describes an accidental extra VPC as annoying to clean up. It offers two ways to avoid the problem. You can pass the value on the CDK deploy yourself:

```bash
-c vpcId=<YOUR_VPC_ID>
```

Alternatively, set `VPC_ID` in `Makefile.local` and run `make deploy-infra`, which passes it automatically.